**Reaching BigQuery from Claude Tag with a stored key**

An organization that wants Claude Tag to use BigQuery, and prefers a stored key over workload identity federation, has an option besides connecting a Google Cloud identity. Its limit is scope, since it serves that single Google service, whereas a federated identity lets Claude call Google Cloud APIs using a short-lived token. This stored-key option is the BigQuery connection.